A graduate student in health informatics is writing a paper and asks whether any company trains AI directly on clinical histories instead of text gathered from the internet.

Epic, the healthcare technology company behind MyChart, was doing so, according to its SVP of R&D, Seth Hain. At Anthropic's "The Briefing: Enterprise Agents," Hain said Epic was internally building what he called medical event models. He defined them as "AI trained specifically on real-world health records rather than general web text." The training data is the distinguishing point in his definition. Hain presented this as work beyond the nearer-term opportunity he saw for agentic AI to help patients, clinicians and health system operators, and he said of the models, "There's so much potential here."